**Q: Quant researcher here. What is Claude Code, and what do finance shops do with it?**

A: Claude Code is a command-line interface for technical teams, including quantitative researchers, data engineers and platform teams building internal tools. It runs in the terminal or an IDE and does agentic coding inside a repo: building, refactoring and testing. According to Anthropic's guide "Claude for the financial industry", finance firms use Claude Code to write and audit quantitative code, including trading logic and data pipelines under version control. The guide's example task for it is "Refactor this module and run the tests."